**Writing a helper function, characters in and Claude tokens out. What constant do I hard-code?**

No single constant is correct. A token is the smallest individual unit a language model works with, and for Claude the number of characters it represents depends on two things: the model and the language of the text. Earlier Claude models average approximately 3.5 English characters per token. Claude 4.7 and later models and Claude Mythos Preview use a newer tokenizer that yields approximately 30 percent more tokens for identical text, so that figure doesn't carry over. It also describes English only. When you need an exact number, use token counting with the model you plan to use.